Estate agents complain that a property-listing assistant is quick on some turns and sluggish on others, with no pattern they can see. The app uses prompt caching on the Claude API, so the developer lists everything the backend varies within a conversation.

Four kinds of change are worth looking for, because each can restart the prompt cache:

1. Switching to a different model.
2. Changing the tools.
3. Changing a request setting.
4. Editing anything that was already sent.

After a restart, the call loses the cache read that would have shortened its time to first token. The fix has two parts: hold the configuration steady for the whole conversation, and keep history append-only, meaning new content is added at the end and earlier content stays untouched. New instructions can arrive as a mid-conversation system message, and effort can be set per message.